`authorization_pending`, `slow_down` and `expired_token` are responses that a browserless device must handle while it polls Zoom for authorization. The pace of that polling is set by the interval that `/devicecode` returns, typically 5 seconds. These requirements belong to Zoom's Device Flow, as described by the zoom-oauth skill in the partner-built Zoom plugin for Claude, which lives in the GitHub repository anthropics/knowledge-work-plugins.